An Owner on a Claude Enterprise plan who changes whether members get Anthropic's emails about new features, tips, and occasional offers will find nothing to click afterward to save, and no success message. Saving is automatic, and the switch position is the indicator of what is set. A failed save is what produces a message, which reads "Email updates from Anthropic could not be saved. You can try again." The text begins with the setting's own name, "Email updates from Anthropic."